**Q: My understanding is that when a print has no revision, Claude for Manufacturing's intake skill both logs the gap and asks the customer about it. Correct?**

Yes. The `customer-inquiry-intake` skill keeps a missing register, which lists things an RFQ (request for quote) never stated, along with why each matters and where it should have come from. It tells Claude to put an absent drawing revision on that register and also to raise it as a question to the customer.

A change that the customer says is coming gets identical treatment: one entry on the missing register and one question. The questions are drafted as sendable email text, and the estimator is the person who sends them.